Months ago Maëlle, a backend developer in Lyon, fixed Claude Code on Amazon Bedrock to an older Opus version by exporting `ANTHROPIC_DEFAULT_OPUS_MODEL` in her shell with an `eu.` model ID. This morning Claude Code opened by asking whether she wants a newer one.

The question comes from the startup model checks, in which Claude Code verifies that the AWS account can use the models it plans to run. When a pin names an older version and the account can invoke the newer version under the same prefix as the pin, `eu.` in her case, Claude Code prompts for an update. If Maëlle accepts, Claude Code writes the new model ID to her user settings file and restarts.

Some pins get no prompt: those in the `env` block of managed settings, those pointing to an application inference profile ARN, and, on v2.1.354 or later, `env` pins in project, local or `--settings` settings.